**Why Claude asks before changing the board**

Olu manages a bakery's orders on a board that appears inside Claude as an MCP App, an interactive UI from a connector. When he asks Claude to add an order, a prompt appears before anything changes, and he wonders whether he must click through it every time.

The action is an app tool, which lets Claude change what the app shows. Claude asks the user to approve an app tool before it runs, unless a saved choice already applies to the call. The prompt can offer **Always allow**. If Olu picks it, Claude can run that tool on later calls without asking, although it can ask again if the developer changes the tool's definition.

If Olu declines, the tool isn't called, and Claude receives an error result that says so. App tools aren't available in every organization or conversation.